**Q: Claude Code says `Can't use the marketplace name "acme-x-tools"`, but none of my registered marketplaces has that name. What's it colliding with?**

It's colliding with a download folder. Claude Code downloads a plugin marketplace added from a `github` source through a folder named `<owner>-<repo>`, whatever that marketplace's own `name` is. A marketplace from `acme/x-tools` therefore goes through a folder named `acme-x-tools`. In Claude Code v2.1.290 or later, while that GitHub marketplace is registered under a name other than `acme-x-tools`, `claude plugin marketplace add` refuses a different marketplace named `acme-x-tools`. The refusal comes after the new marketplace has been downloaded. Check whether you've registered `acme/x-tools` under another name, and give the new marketplace a different `name`.